**Migration guide: from the tool runner to a manual loop, for approval (Python, Claude API)**

An inventory agent on `claude-opus-5-6` analyzes stock with code execution and has a tool that deletes database rows. It began on the SDK tool runner (beta), which executes a tool function as soon as Claude requests it. Deleting rows is destructive, so the call needs validated inputs and a person's approval. The recommended design is a manual loop with the approval check inline, directly before the function call.

Leaving the runner hands you three duties.

1. **Gate at `tool_use`.** Run tools only at that stop reason. Validate the input, ask the reviewer, then call the function.
2. **Resume pauses.** `pause_turn` means that the server-side tool loop hit its iteration limit. Place this block straight after every request, ahead of any other `stop_reason` check:

```python
for _ in range(5):
    if response.stop_reason != "pause_turn":
        break
    messages.append({"role": "assistant", "content": response.content})
    # once a response has a container, also pass container=<last container.id>
    response = client.messages.create(
        model="claude-opus-5-6", max_tokens=16000, messages=messages, tools=tools
    )
if response.stop_reason == "pause_turn":
    raise RuntimeError("giving up: turn still paused after 5 resumes")
```

3. **Track the container.** Code execution, including the web tools' dynamic filtering, gives a response a `container`. Store its `container.id`, send the latest one as `container` on all later requests, and retain it when a response arrives without one.

An application that stays on the runner gates differently in each SDK. In Python, `runner.append_messages(message, tool_results)` doesn't stop the function; `break` does, after a call to `runner.close()`. C# code gates in `Run` and returns a "user declined" result, and Go code gates in the tool's handler.